**Security Best Practices for Zoom webhooks**

"Security Best Practices" is a four-item list in the webhook verification reference of the partner-built Zoom plugin for Claude, part of the anthropics/knowledge-work-plugins GitHub repository. For endpoints that receive Zoom webhooks, it recommends:

1. Always verify signatures
2. Check timestamp to prevent replay attacks
3. Use HTTPS endpoints only
4. Keep webhook secret secure

The signature arrives in the `x-zm-signature` header, and the timestamp arrives in `x-zm-request-timestamp`.